One cause of a 400 error on a user event in Claude Managed Agents (beta) is a content block that belongs solely in platform-emitted content. When Anthropic model policy withholds content, the message content of an agent event can hold a stand-in with a type and nothing else. Copying that stand-in into a user event makes the API refuse the event. The block is named `redacted` and is written `{"type": "redacted"}`.